Organization owner is a Claude Enterprise role that can select scopes (permissions) for an Enterprise Admin API key, but under two limits that apply together. First, the key has to be for the owner's own organization. Second, the only scopes available are the Compliance API ones, such as `read:compliance_activities`. A request that breaks either limit goes to the primary owner, who can select any scope.